**Late result overhead scales with lines**

A late result in Claude API async tools is the further `tool_result` that an application sends for a call it first answered with `status: "running"`. The API adds one or two tokens for every line of output in it, and these count toward input tokens. The result below has three lines, so the per-line addition is three to six tokens:

```json
{ "type": "tool_result", "tool_use_id": "toolu_02", "content": "Scan complete\n2 warnings\n0 errors" }
```